**I'm months behind on bookkeeping. Can Claude help me dig out, and can I stop re-labeling the same vendor every time?**

Intuit QuickBooks in Claude, a plugin available in the United States on web and desktop, covers both. To catch up, have Claude categorize your backlog of transactions, match them to invoices and bills, and reconcile your accounts against your bank statements.

For repeat vendors, set a rule by telling Claude how to categorize them, for example: "My web hosting bill is always software." Know what you're approving, though. If you approve a rule that adds transactions automatically, future matches are added without asking you. Some features depend on your QuickBooks plan.